On a deal flow digest slide, company logos are meant to accent the content rather than draw the eye, so they are displayed at a height of 0.35"–0.5". Each file is a 128×128 transparent-background PNG kept at `/home/claude/logos/[company-name].png`, and brand icons and initial-based fallbacks must not be combined at random. These rules are the logo guidelines in Step 6 of the funding-digest skill, which S&P Global's plugin in the anthropics/financial-services repository provides to Claude.